**How much detail belongs in the errors from a checker script bundled with an Agent Skill?**

Plenty. Validation scripts should be verbose, and their error messages should be specific, because the messages are there to help Claude fix the issue. Here is a good one from a PDF form Skill:

```text
Field 'signature_date' not found. Available fields: customer_name, order_total, signature_date_signed
```

The message names the field that caused the failure, and it also lists the fields that do exist. One of them, `signature_date_signed`, is close to the name that failed, which gives Claude something concrete to correct. Messages like this matter in the "plan-validate-execute" pattern, where a script checks Claude's structured plan before the plan is carried out.